**Recognizing an identifier that starts with `msgbatch_`**

A string such as `msgbatch_013Zva2CMHLNnXjNJJKqJ2EF` identifies a batch of Messages API requests in the Claude API. That value appears in the example HTTP 200 response of Create a Message Batch (`POST /v1/messages/batches`), where it fills the `id` field of the Message Batch object. Code that stores or validates these identifiers should not depend on the `msgbatch_` prefix or on a fixed length, because both the format and the length of IDs may change over time.